**Q: My briefings from the agent-sdk-workshop Chief of Staff agent come out shapeless. How do I get a set format?**

Add output structure to the system prompt in `config.py`. The Chief of Staff breakout in Anthropic's agent-sdk-workshop offers this wording as an example:

```text
Briefings must have three sections: Context (what's happening), Ask (what decision is needed), Recommendation (your take).
```

Context explains what is going on, Ask names the decision the executive has to make, and Recommendation gives the agent's own take. After adding the instruction, run the agent again and read the result, then refine the prompt if needed. The scenario's goal is a briefing the CEO can use with 90 seconds of reading.